**What the MCP connector supports**

The MCP connector is a beta feature of the Claude API that handles the connection to an MCP server for an app. An app that connects through it can currently use only the server's tools, not its resources (data such as documents) or prompts (saved messages). Claude Code and the Claude app support tools, resources and prompts alike. Since support differs, developers should first check which apps will connect to their MCP server before deciding what to add.